Keeping existing operations running takes roughly 2-3% of revenue in capital spending, and funding expansion takes an additional 2-5%, according to the guideline figures in a discounted cash flow workflow for Claude. The first amount is labeled maintenance CapEx and the second growth CapEx, and their total is meant to match the growth strategy of the company being valued. The workflow is the dcf-model skill in the model-builder plugin of the anthropics/financial-services GitHub repository, where the distinction appears in the free cash flow step.